**Q: My managed agent clones a big repo and works for several minutes, and the tool call dies before it's done. How should I wait on long turns with the TypeScript MCP server for Claude Managed Agents?**

The `wait_for_idle` tool blocks until the turn ends or its deadline passes. That deadline is real: a timer drops the stream at `timeout_sec` even if the session emits nothing. On turns that run for minutes, though, the MCP client may time out the tool call first. The anthropics/claude-quickstarts guide gives two mitigations. One is to pass a smaller `timeout_sec` and loop, since `status: "timeout"` comes with `last_event_id` and you can call again. The other is to have Claude poll `get_session` plus `list_events(after_id=...)`.